**Will I get an email when someone asks for more budget?**

*I've been watching my inbox for limit increase requests from our Claude apps gateway. Users swear they clicked Request more in Claude Desktop. Is the mail going to spam?*

No mail is being sent. A Claude apps gateway doesn't email anyone about a **Request more** request.

Look in Claude Desktop instead. If you're a member of `admin_groups` in the gateway's configuration, the account menu shows the number of open requests beside **Apps gateway admin**. Open that page to handle each one: you can raise the user's limit, raise the group's budget, or dismiss the request.